`client.beta().organization().claude_code().managed_settings().rbac_groups()` is a beta resource in the Anthropic Rust SDK for the Claude Code managed settings of an RBAC (role-based access control) group. One group's settings live at `/v1/organizations/claude_code/managed_settings/rbac_groups/{rbac_group_id}`. The write method is `set(RbacGroupSetParams)`, which sends `POST`, and the resource has no `create` or `update`. `retrieve(RbacGroupRetrieveParams)` sends `GET`. Both calls return `BetaClaudeCodeRbacGroupManagedSettings`.

```rust
// params: RbacGroupSetParams
client
    .beta()
    .organization()
    .claude_code()
    .managed_settings()
    .rbac_groups()
    .set(params)
    .await
// returns BetaClaudeCodeRbacGroupManagedSettings
```